Mei is building a recruiting tool with two parts: an automated recorder that sits in on interviews, and a web page through which recruiters join calls themselves. Both work in her company's own meetings and both are refused at meetings hosted by other organizations. She wants to know which credential each part needs.

The refusal is Zoom Meeting SDK Web error 4012, "Anonymous join not allowed". The Zoom plugin's error reference, in Anthropic's knowledge-work-plugins repository, gives two causes: joining a meeting outside your account without authorization, and providing no OBF or ZAK token.

Its solutions depend on who is joining. Bots should use an App Privilege Token (OBF), so Mei's recorder needs one. Users should supply their ZAK token, which covers the recruiters. Meetings within the same account need no token, which explains why her internal tests passed.